**Side by side: the server half and the sandbox half of self-hosted Claude Managed Agents**

A Kubernetes deployment of self-hosted Claude Managed Agents divides into two halves, one for each Helm chart in the release archive. Your PostgreSQL database (16 or later, reachable from the cluster) belongs to neither.

| | Server half | Sandbox half |
|---|---|---|
| Chart | `cma-server` | `cma-sandboxes` |
| Namespace | `cma-server` | `cma` |
| What runs | Two servers behind a Service | A dispatcher and the sandbox pods |
| Other duties | Applies the database schema | Gives each session its own pod, where a worker runs the agent's shell and file tools |

The link between them is the dispatcher, which polls the server for work.

Both namespaces are created by hand and receive the same label:

```bash
kubectl create namespace cma-server
kubectl label namespace cma-server pod-security.kubernetes.io/enforce=restricted pod-security.kubernetes.io/enforce-version=latest
kubectl create namespace cma
kubectl label namespace cma pod-security.kubernetes.io/enforce=restricted pod-security.kubernetes.io/enforce-version=latest
```

Because the install creates namespaces, Roles, and a ClusterRoleBinding, whoever runs it needs cluster-admin rights or the equivalent.

The sandbox half also needs a certificate, which the dispatcher serves and the sandboxes trust. It is generated locally, applied as a TLS Secret and a ConfigMap, and its private key file is then removed:

```bash
(umask 077 && openssl req -x509 -newkey ec -pkeyopt ec_paramgen_curve:P-384 -pkeyopt ec_param_enc:named_curve -nodes -days 825 \
  -subj "/CN=cma-dispatcher.cma.svc" \
  -addext "subjectAltName=DNS:cma-dispatcher.cma.svc,DNS:cma-dispatcher.cma.svc.cluster.local" \
  -keyout tls.key -out tls.crt)
kubectl -n cma create secret tls cma-dispatcher-tls --cert=tls.crt --key=tls.key --dry-run=client -o yaml | kubectl apply -f - &&
kubectl -n cma create configmap cma-dispatcher-ca --from-file=ca.crt=tls.crt --dry-run=client -o yaml | kubectl apply -f - && rm -f tls.key
```

The Secret `cma-dispatcher-tls` holds the certificate with its key, and the ConfigMap `cma-dispatcher-ca` holds the same certificate under the name `ca.crt`.